**Linked accounts and Claude Fable 5.2 thinking blocks**

A linked account is one of two valid routes for replaying a stored Claude Fable 5.2 conversation with its reasoning intact. The other route is the account that originally produced the conversation. Thinking blocks are the `thinking` entries that hold the model's earlier reasoning, and the Claude API drops those that a different account produced. Record which account created each saved conversation, so that a replay job can send it back through that account or through one linked to it.